# Acting on Claude Code review findings without copying them around

After Claude Code reviews a change, Rafael, a tech lead, retypes each finding as a comment on his teammate's pull request. On his own branches he fixes every item by hand.

Flags on the `/code-review` skill, which reviews code for correctness bugs, handle both chores. `--comment` posts the findings on the GitHub PR or GitLab merge request, and `--fix` has Claude apply them.

For his teammate's pull request:

```
/code-review --comment 1234
```

For his own current diff:

```
/code-review --fix
```

The skill accepts three further flags: `--include-nits`, `--include-pre-existing`, and `--max-findings`, whose value is a number `n`, `all`, or `default`. Flags can be combined in one command:

```
/code-review high --comment --max-findings 5 1234
```

The alias `/review` runs the same skill.